The mock-connectors reference is a file in Anthropic's launch-your-agent skill for Claude Code, published in the GitHub repository anthropics/launch-your-agent as a reference implementation for building on Claude Managed Agents. It addresses a founder who wants a connector that can't be wired in the current session. The connectors it names are Slack, email, an issue tracker, the founder's own backend and a brokerage. Three obstacles trigger it: the credential isn't on hand, OAuth is too slow, or the founder just wants to keep moving.